**Q: My vector search gives each result a cosine distance. I've been treating the biggest number as the winner, like a score. Correct?**

You have it backwards. With cosine distance, a lower number means higher similarity, so the smallest distance marks the best match to the user's query. In a RAG (Retrieval-Augmented Generation) search, the distance helps you understand how confident the system is about the relevance of each result, and closer distances mean better matches.

The example in the Claude Academy course "Claude with Amazon Bedrock" shows the ordering. For a question about the software engineering department, the report's software engineering section ranked first with a distance of 0.71, ahead of the methodology section at 0.72.